# The Life of an OAuth Token in the `ant` CLI

A developer using `ant`, Anthropic's command-line tool for the Claude API, can export a static key as `ANTHROPIC_API_KEY` or sign in with OAuth. The second route replaces the long-lived key with a short-lived token, which passes through three stages.

## Issue

`ant auth login` launches a browser, exchanges the sign-in for the token and stores it in a profile, a saved set of settings and credentials. A remote host may have no browser to launch. There, `ant auth login --no-browser` prints the authorize URL and waits in the terminal for the code that results from authorizing.

## Renewal

Because the token is short-lived, it gets renewed, and the renewed token has to be saved. Claude Code's Bash sandbox interferes at this point: a call running inside the sandbox can't save the new token, and the user may then need to sign in again. The way around it is to watch the `expires` time shown by `ant auth status`. Once that time has passed, the user first types this in Claude Code:

```
! ant models list
```

The `!` prefix runs the command outside the sandbox, where saving succeeds.

## Removal

`ant auth logout` deletes the active profile's tokens. Starting with `ant` 2.9.0 it revokes them too, which means sending them to a server: the `base_url` saved in the profile, or otherwise the address in `ANTHROPIC_BASE_URL`. If that variable names a proxy or gateway, the intermediary would receive the tokens. Removing the variable for the one command prevents this:

```sh
env -u ANTHROPIC_BASE_URL ant auth logout
```